**snapchat-ads-campaign-planning**

snapchat-ads-campaign-planning takes a business goal and turns it into a Snapchat Ads campaign brief. The brief has four parts: an objective, an ad-set optimization goal, a KPI (key performance indicator) and a landing experience. This skill is among the 12 in Snapchat Ads – Automations.app, a plugin listed in the Claude marketplace on claude.com.